`system` is a top-level string in the body of `POST https://api.anthropic.com/v1/agents`, the raw HTTP call that creates an agent in Claude Managed Agents (beta header `anthropic-beta: managed-agents-2026-04-01`). Its value is the agent's system prompt, and it sits at the same level as `name`, `model` and `tools`.

```json
{
  "name": "Code Reviewer",
  "model": "claude-opus-5-6",
  "system": "You are a senior code reviewer. Be thorough and constructive.",
  "tools": [
    {
      "type": "agent_toolset_20260401",
      "default_config": { "permission_policy": { "type": "auto" } },
      "configs": [
        { "name": "web_fetch", "enabled": false },
        { "name": "web_search", "enabled": false }
      ]
    }
  ]
}
```

A session can override `system` for that session only, through the `agent_with_overrides` form of `agent`. Under the `auto` permission policy shown here, a tool call can pause for approval; answer `deny` when nobody is watching the run.